**My understanding is that the SigV4 clients in the Anthropic Ruby SDK need a fresh signature on each retry. Correct? And why won't my request with an `IO` body retry at all?**

Correct. Clients that use SigV4 request signing sign every attempt over the exact bytes sent. Enumerable and multipart bodies are therefore materialized first, and `encode_content` passes an already-encoded body through. The anthropic-sdk-ruby CLAUDE.md records that reusing a signature across retries has shipped twice, showing up as 403s. Your `IO` case is deliberate: a body containing an `IO` makes the request non-retryable (see `can_retry`), since pipes can't be rewound.